**`read_call_count`, `write_call_count` and `unclassified_call_count`**

These three fields of the Claude API's Get Connector Usage response classify a connector's tool calls. `read_call_count` holds calls whose trusted read-only annotation marked them read-only, `write_call_count` holds calls whose trusted annotation marked them not read-only, and `unclassified_call_count` holds calls with no trusted read-only annotation. All three count calls, not distinct users. Every call recorded on a classified surface lands in exactly one of them, so they sum to the day's classified calls. The endpoint, `GET /v1/organizations/analytics/connectors`, needs a Claude Enterprise plan and the `read:analytics` scope.